**Q: Which servers does HireOtto Marketing Skills connect to?**

Four connectors ship with the HireOtto Marketing Skills plugin in the Claude marketplace, and each points to its own address on hireotto.com:

- Hireotto Ga4 connects to ga4.hireotto.com.
- Hireotto Google Ads connects to googleads.hireotto.com.
- Hireotto Linkedin Ads connects to linkedinads.hireotto.com.
- Hireotto Tag Manager connects to tagmanager.hireotto.com.

These are MCP connectors hosted by HireOtto, the plugin's maker, and they are how the plugin works with live authorized data. The names follow the platforms involved: GA4, Google Ads, LinkedIn Ads and Google Tag Manager.